**One-Off Action or Standing Automation: Two Ways to Use Zapier from Claude**

The Claude marketplace listing for the Zapier connector describes a link between Claude and 10k+ apps. Besides letting users manage app connections in one place, it offers two modes of work: a single action taken from chat, and an automation that runs on its own. The listing's four suggested requests and many of its tool names can be sorted between these modes.

| | One-off action | Automation |
|---|---|---|
| What happens | A task is done once, from chat | A job runs on its own |
| Suggested request | "Which QuickBooks invoices are unpaid?" | "When a new lead comes in, add it to my CRM and text me." |
| Another suggested request | "Post this update to our LinkedIn company page." | "Sync two apps so new Shopify orders land in Google Sheets." |

**Tools named for actions.** Five tools refer to Zapier actions: `discover_zapier_actions`, `inspect_zapier_actions`, `enable_zapier_action`, `execute_zapier_read_action` and `execute_zapier_write_action`. The two execute tools are named separately for reading and for writing. The QuickBooks question asks for information, while the LinkedIn request publishes something.

**Tools named for workflows.** Eight tools refer to workflows: `create_workflow`, `get_workflow`, `list_workflows`, `update_workflow`, `enable_workflow`, `disable_workflow`, `run_workflow` and `import_zap_to_workflow`. Four more refer to workflow drafts: `create_workflow_draft`, `update_workflow_draft`, `run_workflow_draft` and `publish_workflow_draft`.

The wording of a request shows which mode it belongs to. The lead and Shopify requests describe something that should happen each time a new item arrives, and the invoice and LinkedIn requests concern a single moment.